**I ran `claude --help` and the flag a coworker told me about isn't in there. Does that mean it doesn't exist?**

Not necessarily. The output of `claude --help` doesn't list every flag that Claude Code accepts, so a flag's absence from the help text tells you nothing about whether it is real. Command-line flags are options you pass to the `claude` command to customize how Claude Code behaves, for example:

```bash
claude --add-dir ../apps ../lib
```

It is also worth checking your version, because some flags need a minimum Claude Code release. `--autocompact`, for instance, requires v2.1.221 or later, and `--allow-account-switch` requires v2.1.341 or later. Running `claude update` brings you to the latest version.